`/celigo-handlebars` is a slash command in the Celigo plugin in the Claude marketplace. It authors a new Celigo Handlebars expression or debugs an existing one, drawing on the helper catalog. The expression can belong to any of six places: a mapping, an HTTP body, SQL, a URI, a filter, or a file path.

```
/celigo-handlebars
```